Seeing a Claude Code plugin listed in a marketplace is not the same as being able to trust it. The rule is to limit plugin installs and added marketplaces to sources that are truly trusted, and to examine a plugin's actual behavior before enabling it. How a plugin got listed depends on the marketplace. Curation on a separate track of its own describes the official marketplace, while submission to Anthropic by the person who wrote the plugin is how it reaches the community marketplace.